**Export spend report**

"Export spend report" is a button in Analytics for Claude Team and Enterprise plans that produces a CSV file of per-user, per-model token usage and estimated spend. To use it:

1. Scroll to the "How much is Claude costing?" section.
2. Click "Export spend report".
3. Select MTD, Last Month, Last 90 Days or Custom.
4. For Custom, choose start and end dates.
5. Click "Download".

Custom dates can go back up to 90 days. The most recent data available is from yesterday.